**Reopening a saved chat the next morning**

A user returns to a stored conversation with Claude Mythos 5.2, and the service loads rows, converts them into messages and renders its prompt again. Both moves are risky under the Claude API's preserved thinking: objects from an ORM or database may not reproduce the wire JSON originally sent, and a prompt or opening message rendered after a restart, deploy or template upgrade may read differently. A mismatch invalidates the reasoning after the changed point, so persistence and resume paths get read by hand.